On Claude Models on Google Cloud (Anthropic managed), the callable Admin API endpoints are listed in this table.

| Area | Endpoints |
| --- | --- |
| Workspaces | Create, get, list, update, archive on `/v1/organizations/workspaces` |
| External keys for customer-managed encryption keys (CMEK) | Create, get, list, update, delete on `/v1/organizations/external_keys` |
| Usage and Cost Analytics API (beta) | `/v1/organizations/analytics/usage`, `/v1/organizations/analytics/cost` |
| Legacy Usage and Cost API | `/v1/organizations/usage_report/messages` |
| Rate Limits API, reads | `GET /v1/organizations/rate_limits`, `GET /v1/organizations/workspaces/{workspace_id}/rate_limits` |
| Telemetry destinations API | Endpoints for sending OpenTelemetry traces to an observability platform |